# Glossary: federation settings that are easy to misread

These entries cover Workload Identity Federation on Claude Platform, where a workload presents a JWT from its identity provider and receives a short-lived token for the Claude API. A *federation issuer* describes who signs the JWTs, and a *federation rule* describes which JWTs are accepted.

**`subject_prefix`** (rule). The value compared with the JWT's `sub` claim. The name suggests that it always matches a prefix, but it does so only when the value ends in `*`. Without that trailing asterisk the whole subject has to be equal. `team-a:*` accepts `team-a:builder`, while `team-a:` accepts only a subject that is exactly `team-a:`. Letter case matters, so `Team-A:*` does not accept `team-a:builder`.

**`claims`** (rule). A map of claim names to compare. Every key in the map is checked against the top-level JWT claim that has the same name. When debugging, go through all the keys, not only the first, and look for each one at the top level of the decoded payload.

**Skew window** (validation). The 30 seconds of tolerance applied to the time claims. Subject to that tolerance, `exp` must be in the future while `nbf` and `iat` must be in the past. A workload host whose clock has drifted can have a token rejected even though its signature and other claims are correct.

**`ca_cert_pem`** (issuer). An optional string for an issuer that serves TLS from a private certificate authority. It is accepted by the `discovery` and `explicit_url` source modes, the two values of `jwks.type` in which Anthropic fetches the public verification keys over the network. In the third mode, `inline`, you supply the keys yourself and Anthropic makes no outbound request.